`/legal-clinic:ramp` is the command that starts the ramp skill, the student onboarding walkthrough in the legal-clinic plugin of Anthropic's anthropics/claude-for-legal repository. Adding the `--card` argument generates the one-page reference card.

```
/legal-clinic:ramp
```

```
/legal-clinic:ramp --card
```

The skill's description says to use it when a new clinic student says "onboard me", "I'm new to the clinic" or "getting started", or at the start of each semester.